Tomasz is writing a thin wrapper function in his company's internal tooling so colleagues can browse skills on the Claude API. Before he designs the function signature, he needs to know which knobs the call actually offers.

The beta List Skills endpoint, `GET /v1/skills`, takes three query parameters, and every one of them is optional:

- `limit` controls how many results come back on one page.
- `page` carries the pagination token taken from an earlier response's `next_page` field.
- `source` narrows the list by who made the skill, with `"custom"` for user-created skills and `"anthropic"` for Anthropic-created ones.

His wrapper therefore needs three optional arguments. A call using two of them looks like this:

```bash
curl "https://api.anthropic.com/v1/skills?limit=50&source=custom" \
    -H 'anthropic-version: 2026-10-21' \
    -H "Authorization: Bearer $ANTHROPIC_API_KEY"
```